**Q: I'm writing a raw HTTP client for the Claude API. What does an error body look like, so I can parse it?**

The body has three top-level fields: `type` set to `"error"`, an `error` object, and a `request_id`. The `error` object holds its own `type` and a `message`. This example comes from a request that omitted `max_tokens`:

```json
{
  "type": "error",
  "error": {
    "type": "invalid_request_error",
    "message": "max_tokens: Field required"
  },
  "request_id": "req_011CSHoEeqs5C35K2UUqR7Fy"
}
```

Take care with the two `type` fields. The outer one only marks the response as an error. The nested `error.type` names the category, here `invalid_request_error`, which goes with HTTP 400. The `request_id` sits beside the `error` object, not inside it.